Marcus runs an agent that posts product photos to a marketplace. While debugging, he compares the file names the model requested with the ones his upload code received and finds that they differ. He suspects a bug in the SDK.

The behavior is intended. In the Anthropic TypeScript SDK's beta browser toolset (`browser_toolset_20260801`), a `file_upload` call first passes through the developer's `filePolicy`. After that, both `confirm`, the developer's hook that runs on every call, and the driver's `file_upload` member receive the `paths` and `document_ids` that the file policy returned, not the ones the model sent.

Whatever Marcus's policy returns is what his confirmation step examines and what his driver is given to upload. To explain the mismatch, he should look at his own `filePolicy`. For other members, `input` is what the model sent.